A stable system prompt that is sent on many Claude API requests can be read from a cache instead of being processed each time, but it needs a different shape first. The simple string has to be wrapped in a list containing one block of type `text`. In Python, with the prompt in `system` and the request parameters in `params`:

```python
params["system"] = [{"type": "text", "text": system, "cache_control": {"type": "ephemeral"}}]
```

The `cache_control` field on that block turns on prompt caching for the system prompt.